A real-estate agency's listing assistant pulls property records from an MCP server, an external service that exposes tools to the agent. In the Claude Agent SDK, the server and its authentication sit together under `mcp_servers` (`mcpServers` in TypeScript). The developer migrating to Claude Managed Agents (beta) starts copying the whole block into the agent definition and needs to know where the login details belong.

Managed Agents separates the two halves. The MCP server itself is declared on the agent, next to the model, `system` string and tools. Its credentials are supplied through a vault, and the vault is provided on the session. So the migration has two steps: list the property-records server when defining the agent, then provide the vault holding its credentials on each session that uses it.